Lucía manages shifts at a logistics warehouse. Her developer is automating a Zoom Team Chat group of on-duty staff, adding and removing people as shifts rotate, and has guessed that adding needs a write permission and removing needs a delete permission.

That guess is wrong for channel mention groups. According to the granular OAuth scopes reference in the Zoom plugin for Claude (partner-built, in anthropics/knowledge-work-plugins), which lists the permission strings for each Zoom endpoint, three mention group endpoints share the update scope:

```
team_chat:update:mention_group
team_chat:update:mention_group:admin
```

The endpoints are "Add channel members to a mention group," "Remove channel mention group members" and "Update a channel mention group information." The write and delete scopes for mention groups are listed for creating and deleting the group itself. For the shift rotation, the developer requests `team_chat:update:mention_group` or its `:admin` form.